**Total loop cost: `(N + 1) × R × $X`**

The total loop cost is the projected spend for an eval hill-climb on a Claude-powered app, covering the baseline and every planned round:

```
(N + 1) × R × $X
```

N is the number of rounds, R is the reps (repetitions) per run, and $X is the cost of one pass over all cases at one rep. The `+ 1` is the baseline. Add a rough allowance for the analysis turns in each round, which are typically small relative to the eval itself.